**Q: Someone told me that async tools for Claude Managed Agents are a Claude API exclusive and that cloud customers can't use them. True?**

A: That's mistaken. Async tools, which let the agent keep working and respond to messages while its tool calls run, are offered on three platforms:

- the Claude API
- Claude Platform on AWS
- Claude Models on Google Cloud (Anthropic managed)

The status is beta on all three, so none of them is ahead of the others in that respect, and the required beta header is `managed-agents-2026-04-01`. Support covers select models, and the lists differ in one way: Claude Mythos 5.2, Claude Mythos 5.1 and Claude Mythos 5 are listed for the Claude API and Google Cloud but not for Claude Platform on AWS.